**Breezy HR MCP: tools for adding records**

Breezy HR MCP, the Claude marketplace plugin that connects Claude to a Breezy Hire instance, lists five tools for adding records:

- `add_candidate`
- `add_candidate_by_resume`
- `add_candidate_document`
- `add_candidate_scorecard`
- `add_position`

Every name in this group begins with `add_`. Four of the five refer to candidates, while `add_position` is the only one that refers to a position.